**What should I test in my agent loop before pointing it at Claude Opus 5.6? It mixes server tools with tools that my own code runs, and it's been stable on Claude Opus 5.5.**

Test the case in which one response calls both kinds of tool: server tools and client tools together. Your reply to such a response must contain only `tool_result` blocks. Anything else in that reply, a `text` block for example, makes the Messages API request return a 400 error.

Stability on the old model doesn't prove that this path is correct. Claude Opus 5.6 makes these combined calls more often than Claude Opus 5.5, so a loop that rarely met them before can now meet them more often. Inspect the code that assembles the reply and strip everything except the `tool_result` blocks.